Claude's citations feature, which returns the passages supporting each claim about a document, is marked stable everywhere it is offered: the Claude API, Amazon Bedrock, Amazon Bedrock (bedrock-runtime), Claude Platform on AWS, Claude Models on Google Cloud (Anthropic managed), Claude Models on Google Cloud (Google managed) and Microsoft Foundry. It is also eligible for zero data retention (ZDR), with the caveat that restrictions apply to Covered Models.